`subagents.inline_agents`, found in the Claude Managed Agents (beta) `multiagent_20261001` block, lets an agent delegate to agents it defines itself in addition to those on its roster, the list in `subagents.predefined_agents`. The default value is `{"type": "enabled"}`. Setting it to `{"type": "disabled"}` limits delegation to the listed agents, and the roster then needs at least one entry. A request that disables inline agents and lists none fails with a 400.